**What to give Claude with the BioRender connector, by deliverable**

With the BioRender connector active, Claude can suggest templates and icons from BioRender's scientific library. The input to supply depends on what you are producing.

| You are making | Give Claude | You get |
|---|---|---|
| A grant proposal figure | A description of your research or experimental design | Template and icon suggestions for figures that are clear to reviewers |
| A journal figure or graphical abstract | The text of your paper's key findings | Template and icon suggestions for publication visuals |
| A conference talk, a poster or lab meeting slides | Your experimental workflow or its steps | Icon and template recommendations |

For a proposal, an applicant working on CAR T cell therapy against solid tumors might describe a figure with two panels and ask for matching templates. For a paper, an author writing on CRISPR-Cas9 gene editing in plant cells might describe the planned graphical abstract and request templates for CRISPR mechanisms and plant cell structures. For a talk, a presenter explaining protein crystallization might list protein expression and purification, crystallization, and X-ray diffraction.

A second choice is whether to search or to draft. Searching costs nothing on any BioRender plan. Asking Claude to draft a figure through the connector is treated differently, because each draft counts toward your BioRender AI usage.